A two-person team maintains a Model Context Protocol (MCP) SDK in their spare time. They cannot ship every new protocol feature before a spec release, yet they want users to know the project is dependable.

Tier 2, "commitment to be fully supported," suits them. SEP-1730, the MCP SDK tiering proposal created on 2025-10-29, requires a Tier 2 SDK to:

- pass 80% of conformance tests, which validate its protocol messages
- implement new protocol features within six months
- keep active issue tracking and management
- have at least one stable release

The tier also asks for basic documentation, a published dependency update policy and a published roadmap. The pair can start by measuring their pass rate and cutting a stable release if none exists. SEP-1730 is a Final, historical record, so they should consult the current MCP specification and changelog for later changes.